Andy Fang, DoorDash's co-founder and CTO, told Boris Cherny in an Office Hours interview about working with AI that there is now "so much more that a team of 3 to 5 can do." He suggested that a company should invest in making that small unit move as fast as possible. His reasoning was that getting such a team to work 3 to 5 times faster is "totally game changing for the org."